The `Authorization` header carries the credential in the Claude API reference's example for Get Invite, the beta endpoint `GET /v1/organizations/invites/{invite_id}` that retrieves an organization invite. The API key is sent as a bearer token, meaning that the word `Bearer` comes before the key. In curl the header is written like this:

```bash
-H "Authorization: Bearer $ANTHROPIC_API_KEY"
```